**How a host application hands policy to Claude Code**

An Agent SDK app, an IDE extension or Claude Desktop can start Claude Code and give it managed settings of its own. A developer building such a host should know the default: on a machine where an admin source (one the organization delivers, such as an MDM policy) already provides the policy, Claude Code may disregard what the host sent. The host delivers its values with the SDK's `managedSettings` option, and Claude Code refers to settings that arrive this way as parent settings.